**Q: To change one permission policy in Claude Managed Agents, can I send only the toolset entry and skip my custom tools?**

Skipping them removes them. In Claude Managed Agents (beta), an update to `tools` (csharp, go: `Tools`) replaces the entire array, and nothing is merged with the previous value. Suppose an agent has an `agent_toolset_20260401` entry and a custom tool named `lookup_order`. A request that contains only the toolset entry leaves `lookup_order` out of the resulting array.

The same rule applies in both places where you can change tools: an agent update, and an update to an existing session, which must be `idle`. Build the complete list, change the entry you care about, and include every other entry you want to keep.